**We swapped the advisor's model halfway through a conversation on Claude Opus 5.6 and the request failed with a 400. The pairing is valid, so what broke?**

Most likely the thinking blocks in your history. With the Claude API's advisor tool (beta `advisor-tool-2026-03-01`), three changes count as edits to `tools`: removing the tool, changing its `model`, and changing its `caching`. Any of them invalidates the thinking blocks already in the conversation.

Where the history-editing check is enforced, such a request returns a 400 unless `thinking.block_binding.prefix_mismatch_behavior` is `"drop_block"` (beta `thinking-binding-controls-2026-08-01`) on it and on every later request. The check is enforced for every account on Claude Opus 5.6, Claude Sonnet 5.6, Claude Fable 5.2 and Claude Mythos 5.2, so a valid executor and advisor pairing doesn't prevent this error.